`List<ContentBlockParam>` is the collection that lets one user message in the Claude C# SDK carry a PDF and a prompt about it. Assign the list to `Content` on a `UserMessageParam`, with a `DocumentBlockParam` for the file and a `TextBlockParam` for the instruction. In the example, `base64String` is the PDF encoded as base64 and passed through `Base64PdfSource`.

```csharp
new UserMessageParam {
    Content = new List<ContentBlockParam> {
        new DocumentBlockParam { Source = new Base64PdfSource { Data = base64String } },
        new TextBlockParam { Text = "Summarize this PDF" },
    },
}
```